The ONLYOFFICE Developer Tools plugin appears in the Claude marketplace with eight skills under "What's included". Three names begin with "apps": `apps-embed-sdk`, `apps-plugin-sdk` and `apps-ui-kit`. Three begin with "doceditor": `doceditor`, `doceditor-integration` and `doceditor-plugins`. The remaining two are `web-builder` and `web-converter`. Together they are agent skills for building integrations with ONLYOFFICE developer SDKs and tools.